# Design note: team structure in the Claude Cookbook latency recipe

"Multi-agent teams under latency pressure and budgets" adds a shared elapsed-time clock to an existing team design. This note covers the parts around the clock.

**Coordination is borrowed.** The tools are client-side and come from the Async multi-agent orchestration cookbook. All agents have `send_message` and `wait_for_message`, which pass through a hub held in memory. The lead additionally has `create_subagents` to spawn helpers that work in parallel. A finishing helper does not need to message its result, because the final answer is delivered to the lead automatically. The hub doubles as the run's record, holding tool-call counts for each agent and the log.

**Latency pressure reaches helpers as well as the lead.** Latency pressure is the recipe's way to make a team work faster: one sentence saying that time matters, shown together with the clock. It closes the task prompt and also every helper's brief, the instructions a helper gets when it is spawned. Nothing else in the stock prompts changes. The approach has not been fully tested on Claude Opus 5 and earlier models.

**Caps exist for cost.**

```python
MAX_HELPERS = 4  # cap on concurrently running helpers
```

This limit guards spending and is separate from the timing mechanism. Calls are also bounded, at forty for the lead and fifteen for each helper. A top-to-bottom execution is a single short team run of roughly a minute on `claude-fable-5-1` at effort `xhigh`.

**The code is asynchronous.** The client is `anthropic.AsyncAnthropic()` from the Python SDK, and readers are assumed to know `async`/`await` and the Messages API tool-use loop (a model turn, its tool calls, the results sent back). The environment needs Python 3.11 or newer, the `anthropic` and `python-dotenv` packages, API credit, and a Claude API key in `ANTHROPIC_API_KEY` or a `.env` file.